While sketching the configuration for a genealogy research assistant on Claude Managed Agents, a developer lists three knobs she wants: how hard the model works, whether it runs in a quicker mode, and where its requests are served. She expects three separate fields on the agent, the saved configuration that sessions run from.

All three belong inside the agent's `model` field, written as an object instead of a bare model ID string. Next to `id`, the object takes:

- `effort`, the effort level.
- `speed`, for fast mode, only on a model that has fast mode.
- `inference_geo`, the geography serving the agent's model requests, only on a model that supports geographic inference pinning. Other models return a 400.

```json
{"id": "claude-opus-5-6", "effort": "high", "inference_geo": "us"}
```

Fast mode uses the same form, as in `{"id": "claude-opus-5-5", "speed": "fast"}`.